**Writing a note into HubSpot through the API**

Recording a note in HubSpot's CRM takes two key properties, one for the note's body and one for its timestamp. They are named `hs_note_body` and `hs_timestamp`, and they belong to the `notes` object, according to the endpoint reference of the `hubspot` plugin in anthropics/claude-tag-plugins. The timestamp must be present on create and is given as ISO-8601 or epoch milliseconds.

```
POST /crm/v3/objects/notes
{"properties": {"hs_note_body": "Customer asked about renewal", "hs_timestamp": "2025-02-03T14:30:00Z"}}
```